A legal operations manager has a list of the department's software and wants to know which systems must be hooked up before the litigators can use Claude on their matters. The `/cold-start-interview` skill, the setup interview of the litigation-legal plugin in the GitHub repository anthropics/claude-for-legal, answers this in its "What's connected?" step. The plugin can work with:

- a document management system (DMS): iManage
- document storage: Google Drive, SharePoint, Box
- Gmail and scheduled-tasks
- contract lifecycle management (CLM): Ironclad
- eDiscovery: Everlaw, Relativity, DISCO, Aurora
- legal research: CourtListener, Descrybe, Trellis
- outside-counsel recommendations: TopCounsel

The manager does not need to connect all of them, because core features work with file access alone. The skill's opening message says that features will fall back gracefully instead of failing silently.